While troubleshooting, an open-source contributor suspects a real defect in the workshop's setup script and asks whether it can just be patched on his laptop.

Agent Battle, the Claude Managed Agents workshop in anthropics/cwc-workshops, answers this in its `/cwc-fix` command. Citing workshop rules, it tells Claude not to edit `bot/`, `harness/`, `event/`, `setup.sh` or `host.sh`. If Claude finds an actual bug in any of them, the instruction is to describe it, and the facilitator can fix it upstream.

For the contributor, that means a description of the problem to bring to the person running the session, with the script left unchanged. The fixes that the command does list still run those files, for example `./setup.sh --restart`.